Beta status applies to scheduled deployments in Claude Managed Agents on every platform that offers them. Three platforms do: the Claude API, Claude Platform on AWS, and Claude Models on Google Cloud (Anthropic managed). A scheduled deployment runs an agent on a recurring cron schedule by letting it start sessions autonomously. The beta header associated with the feature is `managed-agents-2026-04-01`.